**`GCP_WORKLOAD_IDENTITY_PROVIDER`**

`GCP_WORKLOAD_IDENTITY_PROVIDER` is a required GitLab CI/CD variable for running Claude Code on Google Cloud's Agent Platform with Workload Identity Federation (the GitLab integration is in beta). It names the Workload Identity Pool provider by resource name and must not include the `//iam.googleapis.com/` prefix. A correctly formed value looks like this:

```text
projects/123456789/locations/global/workloadIdentityPools/my-pool/providers/my-provider
```

The example `claude-vertex` job supplies the prefix itself when it writes the credential configuration file:

```text
"audience": "//iam.googleapis.com/${GCP_WORKLOAD_IDENTITY_PROVIDER}"
```